**Q: A friend told me apps made in Vibecode can have AI inside them, not just be written by AI. Is that correct?**

Your friend is right. Vibecode is enabling its users to create agentic apps, meaning applications with AI capabilities built directly into them, and it does this with the Claude Agent SDK. CEO Ansh Nanda laid out the ambition in Anthropic's case study on Vibecode: "We don't want people to just be able to build apps with AI. We want people to push the edges of possibility and actually create agentic apps." He also said: "We believe vibe coders will be pushing the boundary with what is possible, not just creating simple applications."